A night-shift supervisor wonders whether Claude will still reach the production system after the engineer who set up a community-built connector shuts his laptop and goes home.

The answer depends on transport, one of the checks that the Claude for Manufacturing plugin requires at Tier 2 of its access ladder, the rung for community or third-party MCP servers. The evaluation states whether the server uses local `stdio` or remote transport. A `stdio` server only reaches the session while the machine running it is on, so one running on that laptop is unavailable once the laptop is off.

A companion check asks where the server runs and who hosts it: the customer's machine, the customer's server, or the publisher's cloud. That choice decides who sees the data. If the listing does not state either point, the evaluation records *not found* for it.